The model in `message_start` is not always the one that finishes a stream under server-side fallback, the Claude API beta that retries a refused request on another model. For a refusal before any output, the event names the fallback model, and the first event waits until the fallback attempt starts. For a refusal partway through, it names the requested model. In that second case, take the answering model from `to.model` on the last `fallback` block, or from the `fallback_message` entry in the final `message_delta`.